**Q: My outputs keep failing the syntax check because there's explanatory text around the code. What should I change in the prompt?**

Be more specific about the expected output format. The Claude Academy course "Claude with Google Cloud's Vertex AI" recommends adding instructions like these to a prompt that is evaluated with code-based grading:

```
* Respond only with Python, JSON, or a plain Regex
* Do not add any comments or commentary or explanation
```

The code grader tries to parse the whole output as Python, JSON or a regex, and the Format criterion asks for only the requested code type without explanations. These two lines state that requirement directly: the first limits the response to code, and the second rules out comments and commentary.